Kenji runs operations for an import business whose calls with suppliers happen in Japanese, German and Spanish. The engineer adding captions to their Windows video tool asks which short identifiers match those languages.

The Zoom plugin in the anthropics/knowledge-work-plugins repository has a live transcription guide for the Zoom Video SDK for Windows, and that guide lists these common language codes:

| Code | Language |
|---|---|
| `en` | English |
| `es` | Spanish |
| `fr` | French |
| `de` | German |
| `zh` | Chinese |
| `ja` | Japanese |

Kenji's three languages are therefore `ja`, `de` and `es`. The guide labels these six as common codes. Its example code gets the available languages from `GetAvailableLanguages()` and matches a code against each language's `getLTTLanguageID()` before passing that language to `SetSpokenLanguage`.